**Message: `to use your /ship, turn ship-local off in skillOverrides`**

`to use your /ship, turn ship-local off in skillOverrides` is a Claude Code message that says your custom skill or command didn't load, because its name is one that the built-in commands reserve. Any other line that starts `to use your /ship` or `to use your /steward` means the same thing. You have two ways out. Keep your command's name and turn off the built-in command, or give your command a new name and restart Claude Code.